**Q: What can Anthropic's Small Business plugin read from Zoho Books, and how does that compare with NetSuite and QuickBooks?**

The plugin's connector map says the Zoho Books connector holds invoices, estimates, sales orders, expenses, purchase orders, customer payments, bank and cash account balances, contacts with a 1099 flag, and the organisation record. It has no bill object, no bank-transaction feed, no journals, and no report endpoints for P&L, cash flow or aging. When a skill needs one of those, it asks the owner for the export and says so. NetSuite is listed as a full ledger, reached through reports and SuiteQL. QuickBooks is also a full ledger, with report traps documented in `quickbooks-report-traps.md`.